**Telling which marketplace failed during a plugin install**

To learn which marketplace failed, and why, while Claude Code installs marketplace plugins before the first turn of a `claude -p` run, look for a `system/plugin_install` event whose `status` is `failed`. Its `name` gives the marketplace and its `error` gives the failure message. A marketplace that succeeds is reported with `installed`, which also has `name`. The beginning and end of the whole install are marked by `started` and `completed`. All of these events depend on `CLAUDE_CODE_SYNC_PLUGIN_INSTALL` being set.